With the Anthropic Terraform provider, Claude Platform resources are managed as code. A resource, such as a Claude Managed Agents environment or agent, is written as a block in a Terraform configuration. Edits to that block then pass through review, a plan, and an apply, the same workflow that the rest of your infrastructure follows. The provider is in beta, so its resource types and arguments can change.